**Where session metadata appears in an Agent SDK run**

When a Claude Agent SDK session begins, four inputs go to Claude: the prompt, the system prompt, the tool definitions and the conversation history. At that point the application gets the session's metadata from the SDK's message stream, preceded by hook lifecycle messages if a `SessionStart` or `Setup` hook ran at startup. In both Python and TypeScript, the carrier of that metadata is the `SystemMessage` whose subtype is `"init"`.